**Triggering actions on Claude Code lifecycle events**

For more deterministic control over what happens when a file is edited, a tool is called or a session starts, Claude Code lets users attach their own handler to that event. The handler may be a command, an HTTP endpoint or an LLM prompt. Three places accept the registration: `settings.json`, managed policy settings, and skill or agent frontmatter. These event-driven handlers are called hooks, as described in Anthropic's "Steering Claude Code" article dated June 18, 2026.